# Self-test: routing Transcripts and Safety Cases on Claude Platform

Enterprise Frontier Safeguards (EFS) is in beta. Its customer-owned storage keeps a workspace's Sealed Safety Data in your own Amazon S3 bucket, which may also receive Transcripts and Safety Cases. Answer each item before reading the explanation.

**1. True or false: a workspace can send Safety Cases to your bucket while keeping Transcripts out of it.**
False. The two share one bucket and can't be chosen separately.

**2. Which comes first, selecting the bucket or checking it?**
Checking. Confirm that the bucket can receive these files, and only then select it for the workspace.

**3. Bucket A's roles start with `anthropic-efs-<RoleDigest>-`. Bucket B has a role named `anthropic-efs-ingest`. Which one qualifies?**
Only A. Fixed names such as B's mean that the bucket can't receive Transcripts and Safety Cases. B's owner changes to a new bucket and selects it under both **Sealed Safety Data storage** and **Safety Case and Transcript storage**.

**4. An admin picks different buckets for those two settings on the Data retention page, and the save goes through. Is delivery assured?**
No. A bucket other than the one under **Sealed Safety Data storage** might receive no Transcripts or Safety Cases even after a successful save. Choose the same bucket twice.

**5. Anthropic refuses the bucket during a save. Which of the other edits are kept?**
None. Saving triggers a check that the bucket is set up for Transcripts and Safety Cases, and a refusal halts the entire save.

**6. The Enterprise Frontier Safeguards card is selected, yet Safety Case and Transcript storage isn't on the page. What now?**
Contact your Anthropic account team.